**Decision Guide: What a Customer Chooses When Adopting monday**

monday is an AI workspace, powered by Claude, that is sold through the Claude Marketplace. Its listing leaves several decisions to the customer, and they are grouped here by topic.

**Access.** The listing says that monday's AI runs on the customer's own docs, boards, meetings and data. The customer decides what AI can access.

**Approval and spending.** Two more limits belong to the customer according to the same listing: what AI can sign off on and what it can spend.

**Human involvement in automation.** An AI workflow in monday is an automated process that a user builds from a simple description. While building it, the user decides where people step in. The listing presents this under the headline "Automate any process, end to end" and says the result is that the customer can "scale with full control." An operations team, for instance, could describe a request-handling process and place a person at the final step.

**Type of agent.** A team can bring in ready-made agents or custom ones. In both cases the listing says that they are assigned and reviewed as any teammate would be.

**Purchase route.** monday can be bought through the Claude Marketplace. A customer with an existing Anthropic commitment can apply that commitment to the purchase. The listing also invites organizations to contact the team to find the right path.